A trade journalist writing about workforce skills wants a view from the assessment industry on how AI labs test people's abilities. Anthropic's July 23, 2026 announcement on the Claude Certification Program quotes Vishaal Gupta, President of Enterprise Learning and Skills at Pearson, the company Anthropic works with to deliver the program. Gupta said: "Anthropic has built the first proctored certification among AI labs that uses the same trusted infrastructure for skills, credentials, and verified outcomes that Pearson uses across professional licensure." Proctored means taken under supervision. He also said that AI is moving faster than most people's ability to build the skills to use it confidently, and that verified assessment is built to close that gap. The journalist should attribute the "first" claim to Gupta.